**Passing Claude's argument directly to the payment system**

A handler that reads a payee out of Claude's tool call and pays it unchanged has skipped a safeguard. It can be fixed in either of two ways. The tool can accept an ID so that the code finds the payee in the application's records, or the code can compare the supplied payee with a list that the application maintains. Addresses and URLs get the same treatment. Taking values from the application's own records is one of the main protections for risky steps with async tools on the Claude Messages API.